### One byte at a time defeats the timeout

Consider a custom Python poller for Claude Managed Agents events whose response delivers a byte every few seconds and never completes. No timeout fires, because each byte resets the read clock. That is how `httpx.Timeout(120)` and the `requests` setting `timeout=(5, 60)` work: they apply per chunk, not to the call as a whole. Bounding real elapsed time takes either `asyncio.wait_for()` around the operation or a `time.monotonic()` check in the loop that bails out explicitly once the deadline passes. Using the Anthropic SDK is preferred over hand-rolling the HTTP calls.